**What do the enforcement fields look like on a brand-new Claude API user profile?**

*Building a test fixture for the create call. What should I put for enforcement and the timestamps?*

The reference example response for Create User Profile (`POST /v1/user_profiles`) shows a freshly created profile with these values:

```json
{
  "created_at": "2026-03-15T10:00:00Z",
  "enforcement_actions": [],
  "enforcement_status": "unrestricted",
  "updated_at": "2026-03-15T10:00:00Z"
}
```

So in that example `enforcement_status` is `"unrestricted"`, `enforcement_actions` is an empty array, and `created_at` matches `updated_at` exactly. The remaining fields are omitted here. Be careful with `updated_at` later on: it records when the profile was last modified, but changes to the statuses Anthropic reports do not always update it, so read the status itself instead of watching the timestamp.